**Switching an assistant's mode after many turns**

A writing assistant on Claude Sonnet 5.5 moves from drafting to proofreading thirty turns in. Rewriting the system prompt at that point alters bytes near the front of the request, and because Claude API prompt caching is a prefix match, all thirty turns would fall out of cache. Appending the instruction keeps the earlier bytes as they were:

```json
{"role": "system", "content": "Proofread only. Do not rewrite paragraphs."}
```

This is a mid-conversation system message. Models that support it, Sonnet 5.5 among them, accept it with no beta header.